**Q: Okta wants an exact callback address, but Claude Desktop on 3P seems to use a different local port on every sign-in. A colleague on Entra ID never had this problem. How do I pin it?**

Set `redirectPort`, an integer in the `inferenceIdpOidc` object of Claude Desktop on third-party (3P), since version 2.7032.0. It fixes the loopback port for the sign-in redirect. While unset, the app picks a free port each time. That suits Entra ID, which accepts any loopback port, so your colleague should leave it unset.

Okta requires an exact port match. Choose a port, then register `http://127.0.0.1:<port>/callback` there. If `redirectHost` is `localhost`, register `http://localhost:<port>/callback` instead.